# Questions and answers: what arrived in Claude Code 2.1.310 (October 23, 2026)

**Can an Enterprise Owner give one group Remote Control without giving it cloud sessions?**
This release added separate Claude Code cloud sessions and Remote Control permissions to Enterprise custom roles, so Owners can control access to each by role.

**Why did admin settings start asking for confirmation when switching on Cloud sessions?**
Version 2.1.310 introduced that step for both Cloud sessions and Remote Control. The confirmation lists the custom roles that have the permission in question.

**Can a cloud environment's setup script come from a file I already have?**
Yes. The release added a Choose file button that loads the setup script from a file.

**Where does the setup script's output appear?**
The session start checklist began showing it in a scrolling box.

**Does the Monitor tool work on Vertex?**
It was added there in 2.1.310, together with plugin monitors. Bedrock and Foundry received both as well, and so did setups with telemetry or nonessential traffic disabled.

**Why is a long foreground `sleep` blocked on Bedrock?**
The release that brought the Monitor tool to Bedrock, Vertex, Foundry and the telemetry-disabled or nonessential-traffic-disabled setups also blocked long foreground sleeps in them.

**A mod's image shows only its `alt` text in tmux. Was that addressed?**
It was. A mod's `Image` began drawing inside tmux when `allow-passthrough` and `focus-events` are on, in kitty, Ghostty, and iTerm2 3.5+ with fullscreen rendering.

**How do I tell whether I have this release?**
Run `claude --version` to see the installed version.